The "always comment" list in the variance-commentary skill, found in Anthropic's anthropics/financial-services repository, has three entries: revenue, headcount cost and cash. Other lines are flagged for commentary when their absolute variance reaches the firm's materiality threshold. Lines on this list are flagged regardless, so Claude writes commentary for them even when their variance falls below that threshold.